**Q: How long does Claude Code wait for the first response through a custom base URL? Our gateway can be slow, and I remember it allowing up to 6 minutes.**

The limit is 5 minutes. Claude Code 2.1.347 (December 14, 2026) changed the wait for a first response to end at 5 minutes instead of 5 to 6. This applies to custom base URLs, gateways, Bedrock, Vertex and Foundry. A request that once got its first response just past the five-minute mark no longer has that extra room.

To wait longer, raise the value of this environment variable:

```
CLAUDE_STREAM_IDLE_TIMEOUT_MS
```

Run `claude --version` to check whether your installation includes the change.